Cleanup code that archives some Claude Managed Agents (beta) sessions and deletes others has to pick between two calls, since each operation has its own method. All that either needs is the ID of the session concerned. In the TypeScript SDK, archiving is `client.beta.sessions.archive(id)` and deletion is `client.beta.sessions.delete(id)`. In this example, `shouldArchive` is a boolean from your own application:

```typescript
const id = "sesn_011CZxAbc123Def456";

if (shouldArchive) {
  await client.beta.sessions.archive(id);
} else {
  await client.beta.sessions.delete(id);
}
```